Reading through config files is how a developer at a sheet-music transcription service currently works out where its Claude requests are processed. She would rather see what the organization's traffic actually did.

The `inference_geo` dimension in the usage report of the legacy Usage and Cost API tracks data residency controls, so it can verify geographic routing across a Claude Console organization. Grouping by geo and model gives a daily breakdown:

```bash
curl "https://api.anthropic.com/v1/organizations/usage_report/messages?\
starting_at=2026-02-01T00:00:00Z&\
ending_at=2026-02-08T00:00:00Z&\
group_by[]=inference_geo&\
group_by[]=model&\
bucket_width=1d" \
  -H "anthropic-version: 2026-10-21" \
  -H "x-api-key: $ANTHROPIC_ADMIN_KEY"
```

One result needs care. Usage from models released before February 2026, meaning those prior to Claude Opus 4.6 and Claude Sonnet 4.6, comes back as `"not_available"` for this dimension. The request takes an Admin API credential, and new integrations should use the beta Usage and Cost Analytics API.